**Q: Rotate Tunnel Token, Admin API: where does the tunnel ID go?**

In the URL path. The endpoint is `POST /v1/organizations/tunnels/{tunnel_id}/rotate_token`, and `tunnel_id` is its only path parameter. It is a string holding the ID of the Tunnel whose token you want rotated. With the ID stored in a shell variable, the full URL is:

```bash
https://api.anthropic.com/v1/organizations/tunnels/$TUNNEL_ID/rotate_token
```

The ID is not a body parameter; the body has just an optional `reason`. Keep in mind that this MCP tunnel endpoint is deprecated and will be removed after a migration window. `/v1/tunnels` on the Claude API supersedes it, and new integrations should use that.